**GPLv3 section 6(c): passing along a written offer**

Section 6(c) of the GNU General Public License v3.0 allows conveying individual copies of object code with a copy of the written offer to provide the Corresponding Source, the code needed to generate, install, run and modify the work. This alternative is allowed "only occasionally and noncommercially", and only if the person received the object code with such an offer in accord with subsection 6(b), which covers written offers that accompany physical products. THIRD_PARTY_NOTICES.md in the anthropics/skills repository reproduces this license as the one for FFmpeg 7.0.2.